# Choices to make when adapting the docker-memory demo

Anthropic's claude-quickstarts docker-memory demo runs managed-agent sessions in per-session Docker containers with a persistent memory store. Adapting it raises a handful of decisions.

**Should a session be able to change memory?** If so, attach the store with `access: read_write`. If it should only consult memory, use `access: read_only`, under which the file tools refuse writes to that mount.

**Will several people use the agent?** The demo's README gives one store per end user as the pattern. A different `memory_store_id` starts as a blank slate, and sessions attached to the first store never see it.

**Do you need sessions to run at the same time?** A single poller handles one session at a time. The `ant` CLI stops a work item the moment its `--on-work` script returns, so `on-work.sh` stays attached to the container until the container exits. For concurrency, run `./start.sh` in as many terminals or on as many hosts as you want simultaneous sessions. The environment is a queue and distributes sessions among them.

**Does the agent rely on skills?** Containers here carry only a session token, while the skills API takes the environment key. An agent with skills therefore runs without them, and the worker logs the failed download and carries on. Either bake the skill files into the image, or pass the key into the container as the `docker/` demo does, accepting that demo's weaker isolation.

**Should `claude-lock.json` be committed?** In your own project, yes. The file remembers which resources your definition files became, so editing the agent file and running `ant apply` again publishes a new version of the same agent. The quickstarts repository ignores the file only because every reader creates their own resources.